**Q: Was the CDK-first prompt change in Anthropic's riv2025 long-horizon agent demo ever tested for real? I assumed it was merged and left unproven.**

It was tested. The CLAUDE.md of the archived `riv2025-long-horizon-coding-agent-demo` repository marks the change "VERIFIED (2026-02-26)", based on a live agent run. The project calls the sequence a wait-then-wire flow: wait for the deployment, then wire the frontend to the API. In that run the agent committed the CDK code and stub handlers first, polled the SSM deploy-state, and wrote the full handlers after the deployment succeeded. It also created `frontend/.env` containing `VITE_API_URL`. The configuration recorded for the same date lists the model as `us.anthropic.claude-opus-4-6-v1`.